An artifact can be missing from the list of links in a Claude data export for two reasons: it was deleted, or it was made in a chat before September 16, 2026. For the second kind, the chat itself is the place to look, because the text is usually there. Claude calls these older items legacy artifacts. The list of links is itself a change that is still rolling out to users.